An outside firm told Elena, sole counsel at a medical supplies distributor, that nothing stands in the way of taking on a new dispute. She wants to know how much of that conversation belongs in the record.

The conflicts check in `/matter-intake`, a skill in the litigation-legal plugin of Anthropic's claude-for-legal repository, captures a status and a method:

```
Status: cleared | pending | not-run | waived
Method: corporate-legal | outside-counsel | system-check | informal | other
```

The method should match what the practice profile, the plugin's `CLAUDE.md` file, declares. The check also records who cleared it (name, team or firm), the cleared date as YYYY-MM-DD, and notes on anything flagged but cleared.

Elena must also list the names and entities that were checked: the counterparty, known affiliates, adverse counsel if known, and key witnesses. That list may be thin, but "no" is not accepted.